# Troubleshooting: my Claude application feels slow

Slowness has several possible sources, and the Claude Cookbook (platform.claude.com/cookbook) has separate recipes for them. Match the symptom to the recipe.

**Symptom: users wait too long before any text appears.**
The measure here is time-to-first-token, the delay until the response begins. The May 2025 recipe "Speculative prompt caching" reduces it by warming the prompt cache speculatively while the user is still formulating the query, so the typing time is put to use.

**Symptom: tool-heavy work takes a long time and consumes many tokens.**
Look at "Programmatic tool calling (PTC)" from November 2025. With PTC, Claude writes code that calls tools programmatically inside the code execution environment. The recipe targets both latency and token consumption.

**Symptom: your agent issues tool calls one per turn when several could go together.**
"Encouraging parallel tool calls with a batch tool" (March 2025) addresses this. It uses a batch tool meta-pattern to encourage Claude to make parallel tool calls within a single turn. The pattern is described as encouraging parallel calls, so treat it as a nudge and check the results in your own application.

**Symptom: you are building a spoken interface, and delay matters.**
"Low latency voice assistant with ElevenLabs" (November 2025) combines Claude with ElevenLabs, which handles speech-to-text on the way in and text-to-speech on the way out.

The two tool recipes use different mechanisms. PTC moves tool calls into code that Claude writes, while the batch tool pattern aims to get multiple calls into one turn.